**Q: During a session I'd love to tell every group "five minutes left" without visiting each room. Does the Zoom Windows Meeting SDK have a way to announce something to all breakout rooms?**

It does, and the feature is called broadcasting. The Admin role, which manages running breakout rooms through the `IBOAdmin` interface, sends a message to all rooms with `BroadcastMessage(message)`. The call returns a bool that reports success. In the Zoom plugin's breakout rooms example, published in Anthropic's knowledge-work-plugins repository, a helper takes the message as a `const wchar_t*`, returns early if there is no admin pointer, and logs the result.

```cpp
void BroadcastMessage(IBOAdmin* admin, const wchar_t* message) {
    if (!admin) return;

    bool success = admin->BroadcastMessage(message);
    std::wcout << L"[BO] Broadcast: " << (success ? L"OK" : L"FAILED") << std::endl;
}
```